Claude Code, Anthropic's command line tool for working with Claude models in the terminal, is included with every seat on the Claude Team plan. A member doesn't need a Premium seat to get it. What Premium seats add on the Team plan is more usage, intended for team members whose workloads are heavier.